**Asking a person only about calls that are not read-only**

Letting read-only tool calls proceed while checking the others with a person requires knowing which calls are which. In Claude Code, that signal comes from the tool itself, which may report a given call as read-only, and a mod's hook is now able to see the report and act on it. The claude.com changelog announced this ability for Claude Code mods in an entry filed under the feature category Plugins.